# Code review: a Java job that looks up claude.ai project names

The job under review takes November 2026 rows from a Usage and Cost Analytics API cost report grouped by project, a beta grouping for Claude Enterprise organizations with access to project tags. Those rows hold project IDs, so the job fetches names from two Claude Enterprise Analytics API endpoints: Get Chat Project Usage for `claude_proj_` IDs and Get Project Usage for `chan_` IDs. It was ported to Java from a PHP version. Three changes are requested.

**1. The range stops a day early.** The job sends these values:

```
starting_date=2026-11-01
ending_date=2026-11-30
```

On both endpoints `ending_date` is exclusive, so November 30 falls outside this range. Use the first day of the next month:

```
starting_date=2026-11-01
ending_date=2026-12-01
```

**2. Only the first page is read.** The job calls each endpoint once and builds its name table from that response. Both endpoints are paged. Send the request again, passing the returned `next_page` value as `page`, and continue until `next_page` comes back `null`. Alternatively, let the SDK do the paging, which the `ant` CLI can also do.

**3. PHP spellings were carried over.** The job still uses `claudeProjectID` and `projectID`, which are the PHP names for `claude_project_id` and `project_id`. Java ends both in a lowercase `d`: `claudeProjectId` on the report row and `projectId` in the lookup response. The name field needs no edit, because `project_name` is `projectName` in Java and PHP alike. If the job is ever ported to C# or Go, the three names there are `ClaudeProjectID`, `ProjectID` and `ProjectName`.